Investment adviser, broker-dealer, bank, lender, fiduciary, insurance intermediary and payment services provider are roles that Anthropic says it neither acts in nor holds itself out as filling when it offers its plugin for advisors. The list extends to any other regulated financial services provider. Anthropic instead calls itself "a technology provider only" in the disclosure that accompanies the Claude for Financial Advisors plugin.